**Q: My personal key covers our whole organization, so Claude should just fall back to some workspace when I don't name one, right?**

It won't. A Developer API key scoped to the organization works in several workspaces, so every Claude API request made with it has to name one in the `anthropic-workspace-id` header. Leave the header off and the response is a 400 `invalid_request_error` with this message:

```
This API key is not scoped to a workspace, so this request must include the anthropic-workspace-id header with the ID of the workspace to use. Add the header, or use an API key that is scoped to a workspace.
```

Either fix in that message works. One exception runs the other way: Admin API requests refuse `anthropic-workspace-id`, so omit the header from those.